**OAuth 2.1 in MCP authorization**

OAuth 2.1 is the core authorization framework for the Model Context Protocol (MCP). The MCP authorization guide for the 2026-07-28 protocol cites it as the IETF draft `draft-ietf-oauth-v2-1-13`. Under OAuth 2.1, the MCP server acts as a resource server that validates access tokens, the MCP client acts as an OAuth client on behalf of a user, and an authorization server authenticates that user and issues tokens. Authorization is optional for MCP servers, and this OAuth flow applies to HTTP-based transports.